**Invisible characters in Claude Code prompts**

A terminal draws some Unicode characters as nothing at all. Tag characters, bidirectional controls and zero-width spaces are examples. Text copied from elsewhere can therefore hold content that the person pasting it never sees, including instructions. Claude Code guards against this by stripping such characters at the moment you press Enter, before anything is sent. The cleanup covers the prompt itself and also the contents of any collapsed pasted-text reference that the prompt includes.

Two groups of invisible characters survive the cleanup: the joiners written in Persian and Indic scripts, and the selectors inside emoji sequences.

After a removal, Claude Code either sends the cleaned prompt or returns it to you for review. The notice tells you which happened:

- `Removed 3 invisible characters from your prompt` has two possible outcomes, so look at the input box. An empty box means the prompt went out without those characters. A prompt still sitting in the box was not sent, and you press Enter again.
- `Removed 3 invisible characters · review your prompt · enter to send` always means nothing was sent. Read the cleaned text in the input box, then press Enter to send it exactly as displayed.

A prompt supplied as a command-line argument follows a simpler rule:

```bash
claude "fix the login bug"
```

Here Claude Code removes the characters, displays a notice and sends the cleaned prompt. There is one exception: when the cleaned prompt would start with `/`, Claude Code places it in the input box so that you can review it and send it yourself.